Permitted fallback models are the models that a `fallbacks` entry is allowed to name for a given requested model under server-side fallback, a Claude API beta (`server-side-fallback-2026-07-01`). They appear in `allowed_fallback_models` on `GET /v1/models/{model}`. An entry is rejected with a 400 `invalid_request_error` if it names a model off that list, the requested model itself, or a model that the caller can't access:

```text
'{entry}' is not a valid fallback target for '{model}'. See this model's `allowed_fallback_models` on GET /v1/models/{model}.
```